The Maven coordinates `com.anthropic` (group), `anthropic-java` (artifact) and `3.24.0` (version) identify the Anthropic Java SDK, the Java library for calling the Claude API. Declaring all three in one `<dependency>` element installs it in a Maven project, after which classes such as `com.anthropic.client.AnthropicClient` can be imported.

```xml
<dependency>
    <groupId>com.anthropic</groupId>
    <artifactId>anthropic-java</artifactId>
    <version>3.24.0</version>
</dependency>
```